**Q:** Code review question. A teammate writes `option.WithAPIKey(...)` on every Anthropic client in our Go codebase. Is that the standard way to authenticate?

**A:** It is valid, but it is the exception. The explicit form in the Anthropic Go SDK looks like this, using the `github.com/anthropics/anthropic-sdk-go/v2/option` package:

```go
client := anthropic.NewClient(
    option.WithAPIKey("your-api-key"),
)
```

Reserve it for situations where a specific key has to be injected into the client. Otherwise, call `anthropic.NewClient()` with no arguments, which resolves credentials from `ANTHROPIC_API_KEY`, `ANTHROPIC_AUTH_TOKEN`, or an `ant auth login` profile. That default is preferred for local development. If your teammate's calls contain literal key strings, ask for those to be removed, because keys should not be hardcoded.